**Q: New to agent view in Claude Code. When I open a background session that's stopped, what do I see while it comes back up?**

Since Claude Code v2.1.208, you see the end of the conversation. Opening a session's full conversation is called attaching, and v2.1.208 changed attaching to a session whose process has stopped so that it shows the last screenful of the transcript while the process starts. That lets you read where the session left off during the wait.

Earlier versions displayed only a `Session is starting` note at that stage. Agent view is the screen opened with `claude agents` that lists your background sessions, and it is in research preview, so the interface may change.